If the only identifier at hand is the one Slack assigned to a workspace, such as `T0123ABCD`, it does not belong in `id`, which expects a value beginning `slws_`. A lookup by Slack's identifier, the value found in `slack.workspace_id`, narrows `data` to that single workspace, or leaves it with nothing if the workspace is not set up. In the Anthropic Terraform provider, that lookup is `find_one_by.slack_workspace_id` on `anthropic_beta_claude_tag_slack_workspace`.

```hcl
data "anthropic_beta_claude_tag_slack_workspace" "by_slack" {
  find_one_by = {
    slack_workspace_id = "T0123ABCD"
  }
}
```